The address mcp.paidsync.ai is where the PaidSync connector connects. That connector comes bundled with a Claude marketplace plugin and gives its ads skills a live mode, as an alternative to working from the user's own exports. On the question of changes, the listing states that "the skills ask for your approval before any change." The plugin described this way is Google Ads and Meta Ads Skills by PaidSync.ai.